**What values does the `tool` field accept in `tool_addition` and `tool_removal`? My setup mixes custom tools with MCP connector tools.**

Unless the block defines a tool in the message itself, `tool` takes one of three references:

- A tool declared in `tools`: `{"type": "tool_reference", "name": "..."}`
- One MCP connector tool: `mcp_tool_reference`, with `server_name` and `name`
- A whole MCP toolset: `mcp_toolset_reference`, with `server_name`

Your custom tools use the first form, and MCP tools use the second or third depending on whether you're targeting one tool or the full toolset. These blocks belong to mid-conversation tool changes, a Claude Messages API beta enabled by `inline-tools-2026-09-15` or `mid-conversation-tool-changes-2026-07-01` on models that support mid-conversation system messages, such as `claude-sonnet-5-6`.